The List Workspaces For Service Account response in the Claude API (beta) has two top-level fields. `data` is an array of `BetaServiceAccountWorkspaceMember` objects, and `next_page` is a string or null that serves as the cursor for the next page. An example 200 response shows an entry with six fields:

```json
{
  "data": [
    {
      "created_by_actor_id": "created_by_actor_id",
      "implicit": true,
      "service_account_id": "service_account_id",
      "type": "service_account_workspace_member",
      "workspace_id": "workspace_id",
      "workspace_role": "workspace_admin"
    }
  ],
  "next_page": "next_page"
}
```